**Am I right that the orchestrate example for Managed Agents already ships with failing tests, so the agent isn't starting from nothing?**

Yes. The sample code in `managed_agents/example_data/orchestrate`, part of the anthropics/claude-cookbooks repository, is made up of three files:

- `src/url_utils.py`
- `src/blog.py`
- `tests/test_urls.py`

Together they contain a buggy `slugify()` function and the failing tests that catch the bug. The Claude Managed Agents cookbook `CMA_orchestrate_issue_to_pr.py` zips these files with the rest of the directory and gives them to the agent. The accompanying bug report, `issue_42.json`, shows the symptom as `Café Culture` coming out as `caf-culture`, and it is vague enough that the agent needs to read this code.